Does the `ant` CLI need a browser sign-in or a Claude Console key to call Claude Models on Google Cloud (Anthropic managed)? It uses neither. Preparing it means setting up credentials, giving it a project ID and a workspace ID, keeping unset the settings that can take precedence (API key, authentication token, configuration profile, Anthropic's federation variables), and then confirming the result:

```bash
ant auth status
```

An `(active)` mark on the `Google Cloud` row shows that the setup is in use. The credentials from the first step are Google Application Default Credentials.